**Is a domain block enough to keep Claude away from a host?**

*Once I block a domain in Claude Tag, can I treat that host as completely off limits?*

Not on the block alone. In an Anthropic-hosted environment, a block takes effect when Claude runs a command such as `curl` in its sandbox and the command sends a request through Agent Proxy. That coverage is limited to the channels the bundle applies to, while Claude is working under its own identity. Other requests fall outside it: web search, for one, isn't governed by blocks. For stronger control, also leave the host out of the network access setting of the environment that the channel's sessions run in.